**Q: Does the `/pre-meeting` doc in Claude for Financial Advisors cover risk analytics? And is the stress test a prediction?**

It covers them, and the stress test is not a prediction. According to the plugin's fictional Miller demo, on a real client three reads come from the portfolio analytics and risk platform and are folded in on the document's first pass: volatility and risk drivers, stress test impact, and allocation versus the closest model. The sample labels its stress test as a hypothetical 2022-style rate shock on current holdings, "not a forecast", with an illustrative estimated cost of 14.8%, about $355K. Its other two reads show 11.2% annualised volatility and a nearest model match of Moderate Growth 65/35.